**Getting a value from the URI into an MCP resource function**

A resource function in the Model Context Protocol (MCP) Python SDK needs no URI-parsing code of its own. When a client requests `docs://documents/plan.md` and the function below is registered, the SDK extracts `plan.md` and hands it over as the keyword argument `doc_id`, the name used in the URI's curly braces.

```python
@mcp.resource(
    "docs://documents/{doc_id}",
    mime_type="text/plain"
)
def fetch_doc(doc_id: str) -> str:
    if doc_id not in docs:
        raise ValueError(f"Doc with id {doc_id} not found")
    return docs[doc_id]
```

Here `docs` stores documents by ID. This automatic parsing applies to resources whose URIs carry parameters, known as templated resources.